Two cofounders of a wine-pairing app each finish some organization management from the terminal. One had an everyday Claude sign-in beforehand. The other has only ever signed in for admin work.

Signing in with `ant auth login --profile admin --admin` made `admin` the active profile of the `ant` CLI for both, but their cleanup differs.

The first cofounder switches back to the profile that was active earlier, which for him was `default`:

```bash
ant profile activate default
```

His admin credential remains on disk after the switch. If he won't need it for the next admin session, `ant auth logout --profile admin` revokes its tokens on the server and deletes the credential.

The second cofounder has no other profile. She runs `ant auth logout --all` so that `admin` doesn't stay active. That command revokes the tokens on the server and removes every profile and credential.